**Keeping track of background tool calls in a Python async tool loop**

*I've built ordinary Claude tool loops before, but now calls outlive the turn that started them. What bookkeeping works for async tools over the Messages API?*

A thread pool and two dicts can cover it. Start each job with `executor.submit` on a `futures.ThreadPoolExecutor()`, and store the returned future under the call's `tool_use_id`. Keep an identifying input under the same key, such as the name of the package being tested. That name goes into the result if the call fails or you stop it.

```python
from concurrent import futures

executor = futures.ThreadPoolExecutor()
running: dict[str, futures.Future[str]] = {}
packages: dict[str, str] = {}

# When Claude calls the slow tool:
packages[tool_use_id] = package
running[tool_use_id] = executor.submit(run_tests, package)
```

In this snippet, `run_tests` is your slow function that takes a package name and returns a string.